Novelists complain that a manuscript assistant keeps missing the final sentence of their chapters. The cause is a Python slice: the developer passed Claude's requested end line of -1 straight into `lines[start:end]`, which drops the last line.

In Claude's text editor tool (`str_replace_based_edit_tool`), a `view` call can carry the optional `view_range`, an array of two integers giving the start and end line. Lines are counted from 1, and an end value of -1 means reading to the end of the file.

```json
{"command": "view", "path": "chapter12.txt", "view_range": [180, -1]}
```

The handler has to translate both conventions:

```python
start, end = tool_input["view_range"]
selected = lines[start - 1:] if end == -1 else lines[start - 1:end]
```

Calls without `view_range` read the whole file. The parameter has no role when `path` is a directory.